`ENABLE_CLAUDEAI_MCP_SERVERS` is a Claude Code environment variable that controls whether Claude Code fetches claude.ai MCP (Model Context Protocol) servers. Fetching is enabled by default for logged-in users, and setting the variable to `false` stops it. To turn these servers off from a settings file, use the `disableClaudeAiConnectors` setting instead of the variable.

```bash
export ENABLE_CLAUDEAI_MCP_SERVERS=false
claude
```